An employee-benefits platform would like Claude Fable 5.1 to draft its pension-plan explainers without prompts being kept for a month. The same company also runs a tool that reads members' medical claims.

Claude Fable 5.1 is a Covered Model, meaning it requires 30-day data retention unless the organization qualifies for zero data retention. One route is EFS ZDR, the arrangement that comes with Enterprise Frontier Safeguards (EFS). EFS ZDR is in beta, and an organization can set up EFS only if it qualifies.

That route suits the pension explainers but not the claims tool. Protected health information (PHI) must not be sent to a workspace that uses EFS, which isn't a HIPAA-eligible service and isn't covered under a Business Associate Agreement (BAA). An organization also can't turn on HIPAA readiness once Anthropic has recorded the company's confirmation, made to get EFS, that it doesn't process PHI.